`client.Organization.Workspaces.Update` is the Anthropic Go SDK method that changes an existing workspace. Its three arguments are a context, the `workspaceID` string that identifies the workspace, and a body of type `anthropic.OrganizationWorkspaceUpdateParams`. The HTTP request behind it is POST /v1/organizations/workspaces/{workspace_id}, and the call returns `(*anthropic.Workspace, error)`.

```go
client.Organization.Workspaces.Update(ctx context.Context, workspaceID string, body anthropic.OrganizationWorkspaceUpdateParams) (*anthropic.Workspace, error)
```